Every chapter of an amateur rowing federation uses its own Slack workspace, and one Go service posts regatta reminders for all of them through a single Claude agent. The developer needs each run to use the right chapter's login.

In Claude Managed Agents, available as `client.Beta` in the Go SDK, the agent declares an MCP server (a remote tool provider such as `https://mcp.slack.com/mcp`) without any authentication. The session supplies the credentials by attaching one or more vaults, which are objects that store credentials for MCP server URLs. `VaultIDs` in `anthropic.BetaSessionNewParams` is a string slice, passed together with `Agent` and `EnvironmentID`:

```go
session, err := client.Beta.Sessions.New(ctx, anthropic.BetaSessionNewParams{
    Agent:         anthropic.BetaSessionNewParamsAgentUnion{OfString: anthropic.String(agent.ID)},
    EnvironmentID: environment.ID,
    VaultIDs:      []string{vault.ID},
})
```

His service picks the chapter's vault before each call and reuses the same stored agent ID.